`adspirer-analytics-attribution` is a skill in Adspirer Marketing Analytics, Adspirer's read-only plugin in the Claude marketplace. It diagnoses attribution and the conversion funnel across channels. In practice that means three things: where conversions are credited, where the funnel drops, and why ads may not convert. One stated occasion for using it is a user asking why ads are not converting.